Claude for Apple Watch, Anthropic's app for talking with Claude from the wrist, is available on all plans. Anthropic lists six of them: Free, Pro, Max, Ultra, Team, and Enterprise. Availability has an exception at the organization level, because the app isn't available to some organizations, including those that have enabled HIPAA. On Enterprise, it was also off by default at launch.